**Q: I have a Ruby cleanup script that calls delete on Skills and counts on the API refusing whenever versions still exist. Is that safe?**

That guard is gone as of Anthropic Ruby SDK 1.67.0 (2026-08-27). Before that release, `client.beta.skills.delete(skill_id)` refused while the Skill had any version. Version 1.67.0 changed the call so that it deletes the Skill together with all of its versions.

```ruby
deleted = client.beta.skills.delete(skill_id)
# removes the Skill and every version
# returns Anthropic::Beta::BetaDeletedSkill
```

The return type changed in the same release. It used to be `Anthropic::Models::Beta::SkillDeleteResponse` and is now `Anthropic::Beta::BetaDeletedSkill`, so update any code that names the old class. If your script should spare Skills that have versions, it has to make that decision itself before calling `delete`.